The investigation-memo skill in Anthropic's `employment-legal` plugin names two occasions for its use. One comes when an investigation is far enough along to write the first cut of the privileged memo from the investigation log. The other comes later, when new data has been added and the existing draft memo needs updating. The plugin, also called Employment Counsel, lives in the claude-for-legal GitHub repository.